**Right now we build a separate Docker image per environment, each with its federation IDs baked in. Is that what Anthropic intends for Workload Identity Federation?**

No. The recommended production pattern for Workload Identity Federation (WIF), which authenticates workloads to the Claude API with short-lived tokens, is a single image whose code builds the SDK client with no arguments. In Python:

```python
from anthropic import Anthropic

client = Anthropic()
```

Each environment then injects its own values for five variables: `ANTHROPIC_FEDERATION_RULE_ID`, `ANTHROPIC_ORGANIZATION_ID`, `ANTHROPIC_SERVICE_ACCOUNT_ID`, `ANTHROPIC_WORKSPACE_ID`, and `ANTHROPIC_IDENTITY_TOKEN_FILE`. The image stays identical everywhere it ships. Check that `ANTHROPIC_API_KEY` is unset in those environments, because the SDK ranks it above the federation variables, and a leftover key silently overrides federation.